For a real-estate listing tool, finance wants the cost of two Claude models, counted only where one particular API key was used. The developer runs a separate query per model and merges the results by hand.

One request to the Usage and Cost Analytics API (beta) covers it. Values within a single filter combine with OR, while different filters combine with AND. A filter holds up to 100 values. In a query string, each value uses bracket notation and the filter name is repeated:

```text
models[]=claude-opus-5-6&models[]=claude-sonnet-5&api_key_ids[]=apikey_01Rj2N8SVvo6BePZj99NhmiT
```

Sent to `GET /v1/organizations/analytics/cost`, this matches requests on either `claude-opus-5-6` or `claude-sonnet-5` that the given key also authenticated. The API key dimension applies only to Claude Console organizations, so this example assumes the company has one.